**Homebrew casks for Claude Code: `claude-code` and `claude-code@latest`**

Homebrew offers Claude Code as two casks that follow different release channels. The `claude-code` cask tracks the stable channel, which typically runs about a week behind and skips releases that have major regressions. It installs with:

```bash
brew install --cask claude-code
```

The `claude-code@latest` cask tracks the latest channel and receives each new version as soon as it ships. Neither cask updates automatically once installed.